A custom widget in Claude for iOS (beta on Pro, Max, and Ultra) is changed or fixed by asking Claude. Ask in the chat where the widget was made, for example "Set the goal to 10," or open the widget in Artifacts and type the change in the box at the bottom, which starts a new chat. A widget that fails to load may show "Fix with Claude." New versions usually install by themselves. If one needs more access, or changes a widget fed by a scheduled task or a chat, the widget shows "Update"; tap it, then tap "Allow" or "Update" in the Claude app.